**Anatomy of the inline PDF block in the Claude API**

A PDF travels inline when its bytes are base64-encoded and placed in the request as a `document` content block. In Python, the block and its question look like this:

```python
import base64

with open("document.pdf", "rb") as f:
    pdf_data = base64.standard_b64encode(f.read()).decode("utf-8")

content = [
    {
        "type": "document",
        "source": {
            "type": "base64",
            "media_type": "application/pdf",
            "data": pdf_data,
        },
    },
    {"type": "text", "text": "What are the key findings in this document?"},
]
```

The outer `type` marks the block as a document. Inside `source`, `type` is `base64`, `media_type` is `application/pdf`, and `data` carries the encoded string. The question sits after the document in its own `text` block.

**Use in batches.** The Message Batches API processes many requests submitted in one call, and it uses this same pair of blocks within each request's `params.messages`. Because `pdf_data` is computed once, the document block can be repeated across several requests of one batch. Giving each request its own `custom_id` and its own text prompt turns one call into several questions about one file.

**The alternative.** The Files API stores an uploaded PDF, and a message then refers to it with the source `{"type": "file", "file_id": file_upload.id}`, where `file_upload` is the result of the upload.

**Data handling.** The eligibility terms for PDF support apply to the `/v1/messages` endpoint. Zero data retention is available there as an eligible option, subject to restrictions on the models designated as Covered Models. HIPAA eligibility depends on the route that the file takes: PDFs sent inline through the Messages API qualify, and PDFs supplied through the Files API do not.